**How should I evaluate a token-trimming change on Claude Platform? Input token count went down, so I was about to ship it.**

Hold off until you have checked the net effect. Trimming levers such as tool search, image resizing, context editing and compaction interact with the prompt cache and with each other, so a smaller request is not proof of a cheaper run.

The cache is a byte-exact match on the prefix of the request, and a change anywhere invalidates everything after it. The affected part is then written again instead of read. A write to the 5-minute cache costs 1.25x the input price, while a read costs a small, model-dependent fraction of it. After each change, use cache diagnostics to confirm that your cached prefix survived, then compare total cost.